A "searches made" panel in a research app needs each query and the results that came back. Claude for Foundation Models, in beta for Apple's OS 27 betas, records this on the session's transcript. Matching `.webSearch(let search)` against a record's `content` exposes the `query`, and the results appear there after they arrive. One record exists per server tool call (web search, web fetch or code execution), its Swift type is `ClaudeServerToolActivity`, and the conversation-wide list is `claudeServerToolActivities`:

```swift
let activities = session.transcript.claudeServerToolActivities
```